**Shipping GPLv3 object code together with its source code**

A distributor who puts GPL-covered object code in a physical product, including a physical distribution medium, can meet the license by enclosing the Corresponding Source (the code needed to generate, install, run and modify the work) on a durable physical medium customarily used for software interchange. Object code may be conveyed, on the terms of sections 4 and 5, only when machine-readable Corresponding Source goes out under the license in one of several listed ways. This one is option 6(a) of the GNU General Public License v3.0, which Anthropic's anthropics/skills repository lists for FFmpeg 7.0.2.